**Where the terminal Inspector finds its OAuth configuration**

OAuth settings that concern one server (a static client id/secret, scopes, the enterprise-managed flag) belong in that server's catalog entry, and they are picked up with no extra step. Settings that concern the whole installation, namely CIMD (Client ID Metadata Document) and the enterprise IdP, are shared with the web client: what you save in its **Client Settings** dialog is what the MCP Inspector TUI loads. The shared file is `~/.mcp-inspector/storage/client.json`, and both `MCP_CLIENT_CONFIG_PATH` and the `--client-config` flag can name a replacement:

```bash
mcp-inspector --tui --catalog mcp.json --client-config ./client.json
```